**Q: Users say our support widget "hangs" after they hit send. It runs on the Claude API, but I can't tell which part is making them wait. Where do I start?**

Open Claude Code and run the `latency-optimize` subcommand of `/claude-api`, typed in full as `/claude-api latency-optimize`. It belongs to the Claude API skill, and it measures where your application spends time waiting for the Claude API, which is the thing you can't see yet. The same command can also test changes that shorten the wait without lowering output quality.

For a chat widget, one metric worth knowing is time to first token (TTFT): the time from sending the prompt until the model generates the first token of its response. TTFT matters most when you stream responses and want the interface to feel responsive.